The classic MBE format, as described by the bar-prep-questions skill in the law-student plugin of Anthropic's claude-for-legal repository, is the question shape used for the traditional UBE. MBE stands for Multistate Bar Examination. A question in this format consists of a fact pattern, a call of the question, and four answer choices, one of which is correct.